One of the three scores in a preserved-thinking validation experiment takes no fresh eval run. On Claude models such as Claude Mythos 5.2, the Claude API verifies that a replayed `thinking` block still matches the conversation before it, and a project adapting to that check needs a starting number. The eval's existing score supplies it, because that score describes the request-building harness before any change. In the three-arm protocol this unmodified condition is Arm 1.